**Q: I hop between Opus, Sonnet and Haiku all day in Claude Code. Is there one place to make them all compact at 200K?**

Yes, put `autoCompactWindow` in a settings file. For your own user settings, edit `~/.claude/settings.json`:

```json
{
  "autoCompactWindow": 200000
}
```

That key sets the auto-compact window, the fill level that triggers compaction, for every model.

If one model seems to ignore it, check whether you ever ran `/autocompact` with a size on that model. A window saved that way takes precedence over `autoCompactWindow` in the same file, for that model only. Claude Code also caps the value at each model's context window.